**Which Slack targets can take a Claude Tag Bundle**

A 400 response is what comes back when a Claude Tag Bundle is attached to a group direct message, because group direct messages take no Bundle. Slack channels and Slack workspaces can take one, provided that they were set up beforehand. The act of attaching will never perform a channel's setup. Both conditions apply to the following request:

```
POST /v1/organizations/claude_tag/bundles/{bundle_id}/targets
```

Anthropic's beta Organization API names that endpoint Attach Bundle.